**I think someone may have gotten hold of my Claude API key, but I'm not certain. What do I do?**

Revoke it immediately. Suspicion is enough: Anthropic recommends revoking a Claude API key right away if you suspect it may be compromised.

1. Log in to your Claude Console account.
2. Go to the API keys page at platform.claude.com/settings/keys.
3. Click the menu, shown as three horizontal dots, next to the key in question.
4. Select "Delete API key."

Speed matters because anyone who obtains and uses the key incurs charges on your behalf. The Claude Help Center article "What should I do if I suspect my API key has been compromised?" has more information.